# Worked example: getting `docker/` from first apply to polling

A developer clones anthropics/claude-quickstarts to try `docker/`, the baseline self-hosted sandbox demo, in which a host poller starts one Docker container per Managed Agents session. The host uses rootless Docker.

**The wrong directory.** The developer runs `ant apply` from the repo root. The command creates resources and records their IDs in `claude-lock.json` there. In the demo directory, `ant apply` now reports `Everything is up to date`, yet `./start.sh` says `no environment ID`. Both messages are accurate: `ant apply` walked up and adopted the root lockfile, and the scripts read only a lockfile beside them.

**The repair.** Moving the lockfile into the demo directory is the fix when its keys read `./agents/...`. Here the keys carry a longer path, so the developer archives those resources and starts again:

```sh
# from the repo root, where the lockfile was created
ant apply --prune
# from the demo directory
ant apply --yes .
```

**The missing key.** The developer mints an environment key in the Console for the new environment and copies `.env.example` to `.env`, but leaves the key line commented out. `start.sh` responds with `set ANTHROPIC_ENVIRONMENT_KEY`, which appears whenever the key is neither uncommented in `.env` nor exported in that shell. With the line in place, the output ends with `polling env=env_...`.

**The unreachable service.** A session's container can't reach a service on the host. The demos' runbook gives a fix for rootless Docker:

```sh
SANDBOX_DOCKER_RUN_ARGS="--add-host=host.docker.internal:host-gateway" ./start.sh
```

The container then addresses the host as `host.docker.internal`.